Five phases take an idea for a Claude Cowork plugin to a delivered `.plugin` file. Work begins by learning what the user wants (Discovery) and deciding on component types (Component Planning). Each component is then specified in detail (Design & Clarifying Questions) before the plugin's files are written (Implementation). Delivery comes last, in Review & Package. This sequence is the workflow of create-cowork-plugin, a skill in Anthropic's GitHub repository anthropics/knowledge-work-plugins.